Kenji maintains an open-source library and has a small script that queries GitHub's GraphQL API for pull request data. It works on his laptop. When he has it run inside a Claude Code cloud session, it fails with a `403` and this text:

```
GitHub GraphQL is not available from Claude Code sessions
```

He starts checking the query for typos, but the query isn't what the message is about. In a Claude Code cloud session, this `403` relates to the GitHub proxy, and it means GitHub GraphQL can't be used from the session.

The wording also separates it from other cloud session `403` responses, such as the network error carrying `x-deny-reason: host_not_allowed`. Kenji's next stop is the GitHub proxy guidance for cloud sessions, and he stops expecting the GraphQL script to run there.